In a campaign channel that includes an agency partner as a Slack guest, Malik asks Claude to find last quarter's launch discussion from another channel. Claude won't do it, although an Owner set guest channels to the most open option.

Claude Tag applies this limit in any channel that includes a guest, even when **How should Claude work in channels with guests** is set to **Full access**. There, Claude won't search the workspace, look up people or channels, or read channels other than the one it's in. The results could include content the guests can't see in Slack, which is also why Claude doesn't search private channels.

Changing that setting's value won't help. To have Claude search, look someone up, or read another channel, Malik asks from a channel without guests.